**`aws-external-anthropic:AssumeConsole` and Claude Console sign-in**

`aws-external-anthropic:AssumeConsole` is the AWS IAM permission for federated sign-in to the Claude Console on Claude Platform on AWS. The flow has three steps:

1. Assume an IAM role that has the permission.
2. Open the Claude Platform on AWS page in the AWS Console.
3. Select **Admin** or **Developer** and click **Sign in**.

The AWS Console then issues a JWT and redirects to `platform.claude.com`. On the first sign-in, the platform provisions the Claude Console user just-in-time.